A research director spends hours turning finished reports into slide decks and struggles to staff every interview with a human moderator. She asks whether the AI tool her agency is considering will eventually help with those jobs. At the time of Anthropic's case study, Quillit, the qualitative research product developed by Civicom, planned to use Claude to streamline the entire research lifecycle. It was exploring two additions: an AI moderator for interviews and PowerPoint generation from Quillit reports. The case study presents both as ideas under exploration and does not describe them as released. Product Manager Jason Deniega said, "Our work with Anthropic is just starting."